A plant with uninstrumented equipment can still get a root-cause investigation from the Claude for Manufacturing plugin. With no historian export there is no sensor evidence, so the work continues from inspection, production and maintenance records and the report notes the gap. With no inspection measurements, the statistical process control drift check is dropped and the reasoning relies on the described condition. The skill that degrades this way is `root-cause-capa`, which is designed around scheduled export files, needs nothing else to run, and calls the missing-historian case very common since most assets are not instrumented.